Working from Claude with projects, MCP (Model Context Protocol) servers and clients is covered by several tools whose names state their action. `create_project` and `create_client` are named for projects and clients. `create_project_server`, `connect_project_server` and `cancel_project_server_connection` are named for a project's servers. `call_server_tool` and `check_host_compatibility` complete the group. The seven belong to the MCPJam connector in the Claude marketplace, which reaches hosted MCPJam project resources rather than starting local stdio servers.